Old tasks in Claude Desktop, including their uploads and outputs, can be cleared out after a period of inactivity lasting anywhere from 1 to 3,650 days. This works in third-party mode only, and it leaves projects and memory intact. If the administrator sets no period, or sets a value the app cannot read, no task is deleted. The period, shown as "Task retention period" and available since version 1.52386.0, is set with the integer key `taskSessionRetentionDays`, named `coworkSessionRetentionDays` before version 19.28495.0.